# Onboarding Conversation: Claude on AWS from an Older Java Service

A new engineer and a team lead discussed adding the Anthropic Java SDK to a long-lived service on AWS.

**Engineer:** I see two artifacts related to AWS. Are they interchangeable?

**Lead:** They serve different platforms. `com.anthropic:anthropic-java-bedrock` is for Amazon Bedrock. `com.anthropic:anthropic-java-aws` is for Claude Platform on AWS, and that integration is available in beta. Each provides `Backend` classes, the platform-specific objects that the client uses.

**Engineer:** Which classes?

**Lead:** Bedrock has two. `BedrockMantleBackend` is for the `bedrock-mantle` endpoint, and `BedrockBackend` is for the `InvokeModel` API on the `bedrock-runtime` endpoint. Claude Platform on AWS has `AwsBackend`. All three offer `fromEnv()` and `builder()`. `AwsBackend.fromEnv()` reads `ANTHROPIC_AWS_WORKSPACE_ID` along with the AWS default region/credential chain.

**Engineer:** My trial run threw an exception about our Jackson version. Our Gradle config pins an old release of that JSON library. Can I silence the check?

**Lead:** `checkJacksonVersionCompatibility` on `AnthropicOkHttpClient` or `AnthropicOkHttpClientAsync` disables it, but that option is for someone who is certain that the version is compatible. Are you?

**Engineer:** No.

**Lead:** Then leave the check on. Nothing guarantees that the SDK works correctly once it is disabled. Older Jackson versions also have bugs that can affect the SDK, which doesn't work around all of them and expects us to upgrade Jackson instead. Raise the pinned version to 2.13.4 or higher, which is the compatible range, or remove the override so that the default 2.19.4 applies.